**Q: We have self-hosted Claude Managed Agents on both Compose (dev) and Kubernetes (prod). Is the final step of agent identity issuer setup the same in both?**

It differs. The issuer setup creates a signing key, publishes the public keys, gives the server the key and changes the settings file, and then the server has to pick all that up. In the Compose stack, run this from the Compose file's directory instead of a restart:

```bash
docker compose up -d
```

On Kubernetes, follow the procedure for applying a change to the settings file. That same procedure is also the one to use whenever you changed only the settings or key files.